# Questions from Claude Code Remote Control users

**My terminal says sessions ended while the machine was offline. Can I get them back?**

No. The terminal running `claude remote-control` prints a line like `2 sessions ended while this machine was offline — the environment was cleaned up on the server and can't be resumed.` It appears once your machine has been offline for long enough that the server discarded the Remote Control environment the machine was serving. The number tells you how many sessions were in it, and resuming them isn't possible.

**Is my uncommitted work gone too?**

Look beneath the message. When Claude Code lists kept worktrees there, retrieve any uncommitted work from them. Then run `claude remote-control` again, which starts a fresh environment.

**I tried to report a problem, and every send from the feedback dialog failed. Could Remote Control be involved?**

On versions before v2.1.281, yes. If a Remote Control **Stop** or an urgent cross-session message arrived while the dialog was open, each later send failed with `Couldn't send feedback`. On those versions, close the dialog, open it again, and resend.

**What if the failure says `(request timed out)` or `(couldn't reach the service)`?**

When either phrase sits directly after `Couldn't send feedback`, submit the report a second time. The dialog opened by `/feedback`, `/bug`, or `/share` still has what you typed. If Claude Code's other requests are failing as well, check the network connection.